**Mid key change on Kubernetes, things I had stopped came back by themselves and my edits got reverted. Self-hosted Claude Managed Agents. What's doing that?**

Check whether a tool such as Argo CD manages the deployment. Its automated sync can undo your changes and restart whatever you stop while you replace the sample server API key. The fix is to switch automated sync off before you begin, ahead of stopping clients, editing the Secret, or scaling the server down.

Don't re-enable it as soon as the new key is in place. Two conditions must hold first: everything is running again, and the tool's source matches what you actually deployed.